An engineer at a small medical device company needs a trial plan for his product and worries that a generated draft will read as if it were written for a pill, with drug vocabulary and a dosing table that has no bearing on his device.

The clinical-trial-protocol skill in Anthropic's anthropics/healthcare repository supports both medical devices (the IDE pathway) and drugs (the IND pathway), so its Step 3, Intervention Details, includes two quality checks aimed at this mismatch. Before finalizing, Claude is told to verify that the content is intervention-specific, with "device vs drug terminology used correctly", and that the dose modifications section is "appropriate for intervention type". Step 3 takes the intervention type from the metadata in `waypoints/intervention_metadata.json`, and it describes dose modifications as something added if applicable. The resulting draft is still preliminary and requires professional consultation.